**Already told Claude to "be efficient with tools" and it barely changed anything. Is there recommended wording for getting more simultaneous calls?**

Yes. Claude 4 and later models make parallel tool calls by default when a request benefits from multiple tools, but default prompting might not be sufficient. The remedy is this stronger system prompt:

```text
<use_parallel_tool_calls>
For maximum efficiency, whenever you perform multiple independent operations, invoke all relevant tools simultaneously rather than sequentially. Prioritize calling tools in parallel whenever possible. For example, when reading 3 files, run 3 tool calls in parallel to read all 3 files into context at the same time. When running multiple read-only commands like `ls` or `list_dir`, always run all of the commands in parallel. Err on the side of maximizing parallel tool calls rather than running too many tools sequentially.
</use_parallel_tool_calls>
```

Also confirm that each turn's tool results share one user message, since bad formatting is the most common cause of missing parallel calls.